**Test plan: a nightly script that pushes an agent definition to Managed Agents**

*System under test.* A script reads an agent definition from a repository and applies it to Claude Managed Agents with `agents.update()` (`POST /v1/agents/{id}`). The script is the agent's owner, so it omits the optional `version` field. The checked-in definition includes:

```json
{"model": {"id": "claude-opus-5-6", "effort": "high", "inference_geo": "us"}}
```

**Case 1: unchanged definition.** Run the script twice with no edits in between. Expect the second response to carry the same `version` as the first, because an update that alters nothing does not add a version.

**Case 2: edited prompt.** Change `system` and run. Expect the version to rise by one. Confirm that the script writes the returned `version` next to the `agent_id`, where services that pin sessions can find it, and that `.version` from `GET /v1/agents/{id}` agrees.

**Case 3: competing writer.** Update the agent's `system` by hand just before the script runs. Expect both calls to succeed with no error, and expect the script's prompt, as the more recent write, to replace the manual one. Updates without `version` apply unconditionally, which is acceptable only because the repository is the authority for this agent. Tell the team that manual edits to synced fields will be overwritten without notice.

**Case 4: dropped geo key.** Delete `inference_geo`, the setting that pins which geography serves model requests, from the `model` object and run. Expect a new version with no pin. A supplied `model` object replaces its predecessor, and `effort` is the only key exempt from that, so the missing key clears the pin. Add a check that fails the build when `model` lacks `inference_geo`.